A sponsor's project lead is adding a clinic in Germany to a trial and asks what the protocol should say about participants' data there. When a trial has EU participants or sites, Anthropic's clinical-trial-protocol skill in the anthropics/healthcare repository calls for data processing per the General Data Protection Regulation (GDPR).

Sponsor and sites put a Data Processing Agreement in place. Participants have rights of access, rectification, erasure (the right to be forgotten), data portability, and restriction of processing. The legal basis for processing is participant consent and legal obligations, meaning regulatory requirements. The protocol specifies a retention period, which the skill gives, per ICH-GCP, as a minimum of 2 years after last approval or longer per regulations. A Data Protection Officer is appointed if required. The skill's README notes that its output is not legal or regulatory advice.